Waiting is sometimes the correct response when Claude Desktop can't reach the Enterprise Admin Console for its configuration. Falling back to the device profile switches off the app's HIPAA restrictions, which rules it out for organizations using the console under HIPAA. It also suspends the Claude Code settings in the console's JSON, hooks and restrictions included, and pasting that JSON into the profile doesn't bring them back in Claude Desktop. Organizations that depend on either should not apply the fallback, which is `bootstrapEnabled` set to `false`.